An IT director at a logistics company has rolled out Claude to several departments. Her team oversees every other workplace application with an established set of security tools, and she asks whether Claude can be handled the same way or will need a separate process.

On May 21, 2026, Anthropic introduced 28 integrations between Claude and security and compliance tools. The announcement concerned Claude Enterprise and the Claude Platform. Its stated purpose was that IT and security teams can govern Claude across its platform and suite of products "the same way they govern other applications in their stack." All of these integrations are powered by the Claude Compliance API, which gives enterprise security and compliance teams programmatic access to conversation content from Claude Enterprise and to activity events from both Claude Enterprise and the Claude Platform.